# Finding out why Claude Code skipped a command

To learn why a command never ran in Claude Code, look at the second half of the error line. The explanation sits after the colon, and any fix named there is the step to take. This advice applies to messages containing `Claude Code did not run this command`, since that phrase only states the outcome and leaves the cause to the text that follows it.